A developer building a language-tutoring app tries Claude Opus 4.8 on claude.ai, likes the conversation, and wonders what standing instructions sit behind that chat. Her first plan is to coax the wording out of the chat window, one question at a time.

She can read it directly. Claude Opus 4.8 uses a system prompt, meaning instructions supplied to the model ahead of the user's messages, on claude.ai and the Claude apps. Anthropic publishes that text in the system prompts release notes of the Claude Platform documentation. The Claude Opus 4.8 entry is at https://platform.claude.com/docs/en/release-notes/system-prompts/overview#claude-opus-4-8.

The scope matters: the published text is the prompt that Claude Opus 4.8, a legacy model with the Claude API ID `claude-opus-4-8`, uses on claude.ai and in the Claude apps.